Tool-execution blast radius describes how much a tool can affect when it runs in a self-hosted Claude Managed Agents sandbox (beta). Tools execute with whatever permissions your process has, so the process's access sets that reach. Two measures keep it small: apply least privilege to the process user, and mount only the directories that your tools require. Both are the developer's responsibility.